# Troubleshooting message threads: dropped streams, fallbacks and caching

These entries cover message threads on the Claude Messages API, a beta that needs the header `message-threads-2026-08-12` on each request. A create request starts a thread from the full conversation, and a continue request adds only new messages.

**A continue request's stream ended without `message_stop`.**
Repeat the same continue request. Two 400 codes mean that retrying is over: `thread_already_continued` and `thread_continue_in_flight`. On either, send your own copy of the whole conversation in a new create request.

**A refusal came back even though `fallbacks` was set.**
Check which model the thread uses. With Claude Opus 5.6 or Claude Sonnet 5.6, the API might skip the server-side fallback models on a thread, raise no error, and hand back the refusal. Resend the full conversation without `thread` to get the fallback models tried. A tool runner that uses a thread needs the thread turned off.

**A fallback model answered, and later turns should use it too.**
A thread keeps one model, so this calls for a new thread. Find the `fallback_message` entry in the response's `usage.iterations`, set `model` on the new create request to the model it names, and don't include `fallbacks`.

**Nothing is cached, although every request sends a top-level `cache_control`.**
The conversation may still be too short. The API caches nothing until the full conversation plus `system` and `tools` reaches the minimum cacheable length. Keep sending the field on each request, since it is one of the thread's fixed fields.